`cma-dispatcher`, the Kubernetes dispatcher for Claude Managed Agents (CMA), has three timing flags. `-api-request-timeout` (default `30s`) is the time one CMA API request may take before it fails. `-sweep-interval` (default `5m`) is how often sandboxes are checked against the API. `-handoff-wait` (default `120s`) is the time a session has to reach a running pod that collects its work item, and the work queue's reclaim window is twice that value.